Support teams that want to operate their Richpanel helpdesk from Claude can do so through a connector published in the Claude marketplace. The same connector also covers Richpanel's AI support agent, so the helpdesk and the agent are both run from Claude. In the marketplace the listing carries the name Richpanel AI and has an "Add to Claude" button.